`anthropic.AnthropicBetaCompact2026_09_04` must be in `Betas` for compaction to work in the Go SDK's tool runner, the beta helper that drives tool use loops on the Claude API. Compaction here means replacing the conversation history with a summary. The runner method that requests it is `CompactBeforeNextTurn`, called on a runner like this:

```go
runner.CompactBeforeNextTurn(anthropic.BetaCompactionConfigUnionParam{})
```